**Finding why MCP tunnel setup failed on Helm or Docker Compose**

A Docker Compose operator reading a Claude Enterprise MCP tunnel setup log meets names from the Helm chart and has to translate them. The `.env` variables `TUNNEL_ID` and `TUNNEL_DOMAIN` appear as `tunnel.id` and `tunnel.domain`, and keys of the `mcp-tunnel` Secret correspond to files in `data/`. Helm operators fetch the log from the setup Job, substituting their install name if it isn't `mcp-tunnel`:

```bash
kubectl -n mcp-tunnel logs job/mcp-tunnel-setup
```

On either deployment, the cause is logged with `init failed`.